**Who runs `git clone` when the sandbox is mine?**

Your side does. With Claude Managed Agents, Anthropic mounts `file` and `github_repository` resources into the container only in `cloud` environments. A `self_hosted` environment runs tools in a container you control, and connectivity is outbound-only, so Anthropic never dials in to place anything there.

The pattern has two steps. First, record pointers to what the session needs, such as a repository location or a file reference, in `sessions.create(metadata={...})`. Second, have your orchestrator use those pointers to fetch the files or clone the repository before it dispatches the work. Don't also list them as session resources: self-hosted environments reject `file` and `github_repository` with a 400 error.